The order of events explains a brief gap that developers may notice while polling a memory-curation job in Claude Managed Agents. First the job's status becomes `running`. Next the workflow makes a clone of the input memory store. Only afterward is the new store's ID reported. A poll that lands in the gap finds nothing in the dream's `outputs` array (C# and Go: `Outputs`), and this is not a failure. Dreams are a research preview on the Claude API.